`fail_on` is the input of the Claude Security GitHub action that decides which findings fail the pull request job. It works from each finding's severity and confidence, which AI agents set and which can both change between runs. The plugin's CI guide describes the trade-off: `medium` catches more flaws and blocks more merges, while `confident-high` blocks fewer but passes a real CRITICAL or HIGH finding whose confidence is medium or low.

```yaml
        with:
          fail_on: medium
```